A per-user token can reach an MCP server without the admin's bootstrap endpoint ever seeing it. The endpoint returns a header value containing the template `{{gateway_token}}`, and the Claude for Office add-in fills it in and sends that header with each request to the server. Such `headers` are optional and sit beside an interpolated `url` and a `label` that the add-in UI displays. Entries of this shape make up the `mcp_servers` array, the user's list of MCP connections.

```json
"mcp_servers": [
  {
    "url": "https://internal.yourcompany.com/mcp/risk",
    "label": "Risk Dashboard",
    "headers": { "Authorization": "Bearer {{gateway_token}}" }
  }
]
```